**Four levers on the total loop cost**

The budget levers of an eval hill-climb are four ways to lower what it costs to improve a Claude-powered app over repeated eval rounds:

- run fewer rounds;
- run fewer reps;
- grade with a cheaper judge model;
- trim the eval to its discriminating cases, meaning those with the highest cross-rep variance in the baseline run.

Offer them when the user hesitates at the presented total. Trimming comes with a condition: the full set is run on the baseline and the winner at the end to confirm the result.